**I'm an Owner of our Claude organization. Claude in Slack picked up something wrong about one of our projects. Can I fix what it remembers?**

You can. Claude Tag, the Slack experience where people tag @Claude to give it tasks, stores its context at two scopes: for each channel and for each Slack workspace. As an Owner you're able to look at that memory, change it, or remove it. For a wrong detail, you can correct the memory by editing it, or delete it if it shouldn't be there at all. Because memory is held both per channel and per workspace, check which of the two contains the mistake. Claude Tag is available in beta on Team and Enterprise plans.